The run-creator-campaign skill, included in the Claude marketplace plugin Hermoso Creators & Affiliates, sets up and runs a creator campaign with Hermoso. In such a campaign the brand pays creators for posts about it. The skill's steps include writing the brief and picking the payout model: per 1,000 verified views, per approved post, or a pool.